# Reference: what content capture changes in Claude Cowork's OpenTelemetry events

Claude Cowork streams events to an OpenTelemetry collector on Team and Enterprise plans. Content capture, set by the `otlpContentCapture` device policy for sessions started from Claude Desktop, decides how much detail the events hold. It can include user prompts and it can include tool details, and these affect different events.

| Activity | Recorded without the relevant capture | Added by capture |
|---|---|---|
| User prompts | Each prompt, without its text | The full text, when capture includes user prompts |
| Tool and MCP calls | Tool name, success or failure, execution time | With tool details: the parameters (for MCP tools, including the MCP server and tool names) and the error message of a failed tool |
| File access | Folders that users connect to a session | With tool details: paths of files Claude reads, modifies, or otherwise touches, including through MCPs |
| Skills and plugins | Which ones Claude uses, with a placeholder name for those not from Anthropic | With tool details: no placeholder substitution |

Three items are exported under every content capture setting: user email addresses, the paths of connected folders, and API error messages.

The two kinds of error message follow different rules. A failing tool's error message needs tool details, while an API error message is always included. Because an API error message can sometimes repeat part of the request that caused it, request content may reach the collector even with capture off. Filter or redact at the collector if that is a concern.